**Worked Example: Sorting an Outreach Inbox with the La Growth Machine Extension**

Suppose a sales representative has connected La Growth Machine (LGM), a multichannel sales outreach platform, to Claude and wants to work through the morning's conversations. The extension gives Claude direct access to her LGM data, and its listing says Claude can read conversations, explore leads, list campaigns, analyze performance and save AI-generated preferences. The steps below pair each of her needs with the tools whose names match it.

1. **Finding what needs attention.** For conversations awaiting an answer, the matching tool is `get_conversations_to_reply`. Its neighbors are `get_unread_conversations` and `get_favourite_conversations`, and `search_conversations` suits a hunt for one particular thread.
2. **Reading a thread.** `get_conversation_messages` is named for the messages inside a conversation.
3. **Checking identities and members.** The extension offers `list_identities` and `list_members`. A third tool in this group, `save_identity_preference`, is named for saving a preference.
4. **Replying.** Two sending tools exist, one per named channel: `send_linkedin_message` and `send_email_message`.
5. **Clearing the rest.** A thread that can wait fits `snooze_conversation`, and a finished one fits `archive_conversation`. Each has a counterpart, `unsnooze_conversation` and `unarchive_conversation`.

Taken together, these steps touch 14 of the extension's 22 tools. The other eight deal with campaigns, audiences and leads.